**Q: We're a small team that needs video calls with chat and screen sharing soon, and nobody wants to design a call screen. Am I right that Zoom's UI Toolkit fits us?**

A: Yes, your case matches what the Zoom plugin's `ui-toolkit/web` skill recommends it for. The skill suggests the Zoom Video SDK UI Toolkit, a prebuilt video UI library for the web, in four situations: you want a complete video solution quickly, you need Zoom-like UI consistency, you do not want to build custom video UI, or you need standard features such as chat, share and participants. Your deadline, your feature list and your wish to skip interface work cover three of those four.